**The `nickname` claim: an agent's name, up to 64 characters**

`nickname` holds the agent's name in a Claude Managed Agents workload authorization grant, the short-lived JWT that Anthropic sends to your token endpoint (beta, available by request). The customer sets it, and "Ticket triage" is the documented example. Names are truncated to 64 characters, and the claim might not be present at all. Don't use `nickname` for authorization; identify an agent by `iss` and `sub` together.